**Q: What does Headstart's co-founder think AI coding will do to the value of software engineers?**

Nicole Hedley expects it to rise, and she frames the idea as a hypothesis. Hedley co-founded Headstart, an AI-native software development company that reports Claude writing 90-97% of its client code. In Anthropic's case study on the company she said: "My hypothesis is software engineers will be way more expensive, and the expertise will be more important with what good looks like, and how to plug the pieces together." The two kinds of expertise she singles out are recognizing good work and knowing how the parts fit together.